**Q: Am I right that the Claude in Chrome pilot was only meant to protect Claude's own users, with nothing in it for developers building their own browser agents?**

A: That misses part of it. When Anthropic announced the Claude in Chrome pilot in August 2025, it said it wanted real-world feedback from trusted partners on uses, shortcomings and safety issues. That feedback would let it build robust classifiers and teach future models to avoid undesirable behaviors, so that browser safety keeps pace as capabilities advance. Anthropic named two groups that would benefit: Claude users, who would be better protected, and anyone building a browser-using agent on Anthropic's API, with whom it wanted to share what it learned.